Related, extracted and predecessor performance each have their own check in the Claude for Financial Advisors SEC compliance checklist, a July 2026 snapshot of the rules. Related performance must include all related portfolios, or else meet the carve-out criteria. Extracted performance, meaning results drawn from a larger portfolio, must provide or offer to provide the results of the total portfolio it was extracted from. Predecessor performance requires personnel and accounts that are sufficiently similar, and disclosures must be included.